A market-research firm launches an overnight job across hundreds of sources, watches costs climb, and looks for a way to attach a spending cap midway. Claude Managed Agents (beta) has a session budget for this, but it must be set when the session is created; one can't be added to an existing session. The budget caps the session's spend, including dynamic workflow runs, the bulk jobs in which many agents work in parallel. When the session reaches the budget, runs pause, and a client may see `workflow_run.status_idle`. Raising or removing the budget resumes the runs that it paused, and `workflow_run.status_running` is sent again. For its next job, the firm creates the session with a budget from the start. The amount is in cents, so a `max_list_cost.amount` of `"25000"` caps spend at $250.00.